A developer who has set `ANTHROPIC_API_KEY`, has set `ANTHROPIC_AUTH_TOKEN`, or has an `ant auth login` profile does not need to write any credential into TypeScript code that calls the Claude API. Any one of those three can be picked up from the environment by the SDK client when it is built with empty parentheses. That call, `new Anthropic()`, is the recommended choice over a hardcoded key when working locally.

```typescript
const client = new Anthropic();
```